A freelance developer has been hired by a language school to keep its course FAQ, stored outside Zoom, in step with Zoom Virtual Agent. She has the Zoom plugin for Claude installed and wants to know which of its skills to draw on, and in what sequence.

The partner-built Zoom plugin in anthropics/knowledge-work-plugins answers this in its Virtual Agent Knowledge Base Sync Pipeline use case, which names a skill chain, an ordered list of the plugin's skills for the job:

1. `virtual-agent`
2. `zoom-rest-api`
3. `zoom-oauth`

She starts with `virtual-agent`, moves to `zoom-rest-api`, and finishes with `zoom-oauth`. The flow they support loads articles into the Virtual Agent knowledge base and includes configuring an OAuth app with the required scopes.